**My late results start with the job ID that my own app generated. Doesn't that make them trusted content?**

No. With async tools on the Claude Messages API, a late result is the `tool_result` block that delivers output for a call you first answered with `status: "running"`. Repeating the job ID in it is useful when several calls run at once, because it can help Claude tell which call the output belongs to. The ID doesn't change what the block is.

A late result remains tool output, so handle it as untrusted. For example, `Job 12: 120 of 228 tests done so far. FAILED test_login` begins with your label, yet what follows comes from the test run. Text from sources outside your control should also stay out of the call's first running result.